**My understanding is that once I report a vulnerability in the Anthropic SDK for Rust, Anthropic confirms it got the report and then agrees the schedule with me. Is that right?**

Yes, that matches what the policy commits to. In the SECURITY.md file of the anthropics/anthropic-sdk-rust repository, Anthropic writes: "We will acknowledge your report and work with you on a timeline for a fix and disclosure." So there are two parts to the response. Anthropic acknowledges the vulnerability report, and then it works with the reporter on when the fix will come and when the issue will be disclosed. Both the fix and the disclosure are covered by that shared timeline.